Hostinger Horizons is an AI-powered website and web app builder that the web services company Hostinger launched in partnership with Anthropic. It turns natural language prompts into fully functional online presences. The product is aimed at less-technical users such as entrepreneurs and business owners. A user describes an idea, for example a fitness tracker or a specialized tool for their business, and the system creates a working application customized to that user's needs.